**Q: Some lines in my Claude batch results are nearly empty, with no message and no error. Is my download corrupted?**

Probably not, if the `type` on those lines is `"canceled"` or `"expired"`. In the Claude API, canceled and expired Message Batch results are made up of a `type` field alone. That value is the reason processing of the request was not attempted, so there's no `message` and no `error` to read. Complete, valid lines of each kind look like this:

```json
{"custom_id": "request-3", "result": {"type": "canceled"}}
{"custom_id": "request-9", "result": {"type": "expired"}}
```

The `custom_id` on the line still tells you which of your requests went unprocessed.